A university's research computing administrator must send every lab's Claude Code traffic through a service the university operates. She has been guessing what that service should pass along by watching requests fail one at a time.

Two pieces of Claude Code documentation work together for her job. "Roll out an LLM gateway for your organization" is the admin checklist for deploying a gateway, the service between Claude Code and the model provider. That checklist relies on the "Claude Code gateway compatibility guide" as its technical reference.

She follows the checklist for the rollout and opens the compatibility guide for specifics: which endpoints Claude Code calls, which headers and body fields must be forwarded, and which features break when they aren't. The guide is written for operators. A researcher who was simply handed a credential should read "Connect Claude Code to an LLM gateway", which covers per-developer configuration and troubleshooting.